Claude Models on Google Cloud (Anthropic managed) is a platform that Anthropic itself operates. It is separate from Google's Vertex AI, even though both names mention Google Cloud. Anthropic's docs call Claude on Vertex AI "Claude Models on Google Cloud (Google managed)", so the words in parentheses tell the two apart. A statement that a feature is or isn't available on Vertex AI does not settle whether it works on the Anthropic-managed platform.